**Claude Fable 5.2: self-review through subagents**

Claude Fable 5.2 can start subagents, meaning additional agents that it hands work to, in order to review its own work. Anthropic observed this in an agentic coding product at higher effort levels such as `xhigh` and `max`, where effort is the Claude API parameter that controls how deeply the model thinks. On the same tasks, Claude Fable 5.1 didn't do this. The difference matters for budgeting a migration, because subagents can account for a large part of what a session costs.